**Briefing: the RelayOrb plugin for Claude**

RelayOrb is a plugin listed in the Claude marketplace, where its page carries an "Add to Claude" link. The listing gives the plugin three jobs: generating RelayOrb gateway configurations, checking request reservations against app budgets, and setting up local MCP recording. MCP stands for Model Context Protocol.

Two items come with the plugin, and their names differ only in the case of the first letter. The capitalized one, Relayorb, is a connector, and the address it connects to is mcp.relayorb.com. The lowercase one, relayorb, is the component that the listing describes in terms of tasks.

According to the marketplace listing, relayorb covers four kinds of work:

1. Setting up RelayOrb model routes.
2. Configuring app rates and spending limits.
3. Diagnosing held reservations.
4. Recording or replaying a local stdio MCP server, where stdio means standard input and output.

The four tasks are worded more specifically than the plugin's overall summary. Where the summary speaks of checking reservations against app budgets, the relayorb description names spending limits and reservations that are held. On recording, the summary mentions only setting up local MCP recording, while the relayorb description adds replay and identifies the target as a local stdio MCP server.